**Is there anything on Claude Academy made specifically for schools? I coach teachers across a district.**

Yes. Claude Academy has a collection called Claude for K-12, and instructional coaches are one of its named audiences, alongside K-12 teachers and district teams. It gathers three kinds of material: courses, guides, and classroom workflows. The collection's stated aim is to support the craft behind great teaching.

Its "Start here" list opens with the course "AI Fluency for pK–12 educators" and also includes the course "AI Fluency for pK-12 Train the Trainer" and the tutorial "Claude for Teachers in action." You can find the collection at academy.claude.com/collections/k-12.